# The code grader and its two criteria

The code grader is the part of an evaluation that checks code generated by Claude for technical correctness. It is responsible for two criteria. Format means that the response returns only the requested code type, which is Python, JSON or Regex, without explanations. Valid Syntax means that the generated code parses correctly as the intended language. Whether the response addresses the task accurately is a third criterion, and a separate model grader handles it.